A developer of a recipe planning app runs many test sessions with a lead agent and its helpers. Filling in an architecture diagram's storage notes, he assumes the conversations vanish once the agents finish.

They don't. In Claude Managed Agents (beta, header `managed-agents-2026-04-01`), sessions are stateful resources, and their transcripts persist until you delete them. A session that has completed its work still has its transcript stored unless he deletes it.

Session threads, where each agent in a multiagent session does its work, are not eligible for zero data retention (ZDR). One exception applies: self-hosted Managed Agents under Legacy ZDR. Outside that case, his notes should list the feature as not ZDR eligible and treat deletion as a step he takes for transcripts he no longer wants kept.